**Q: When I poll a Snowflake statement handle and get a 202, that means it's still going and I should check again later, correct?**

Correct. For `GET /api/v2/statements/{handle}` in the Snowflake SQL API v2, where the handle identifies a submitted statement, the snowflake-api skill's reference in Anthropic's claude-tag-plugins repository gives four outcomes. A `200` comes with data, a `202` means the statement is still running, a `422` means it failed, and a `404` means the handle is unknown or has expired.

The endpoint accepts two query parameters. One is `requestId`. The other is `partition`, an integer counted from 0 that selects which piece of a split result to return; you leave it out when you want partition 0.